An intruder who holds a connect token and a certificate's private key from your tunnel stack can run a proxy that Anthropic trusts and read your requests. The response to such a compromise of a Claude Enterprise MCP tunnel extends to the servers the tunnel reaches. If it routes to two MCP servers and one authorization server, go through all three. For each, the required action is to rotate the OAuth tokens and secrets that the server issued.